Everything is set up for Luca's first run: the agent exists, the files are mounted, and the session has an ID. He is a freelance developer building a quoting tool for a client, and he now has to tell the agent which customer to work on.

Work in a Claude Managed Agents (beta) session is kicked off by sending a `user.message` event, whose `content` is a list of blocks such as a `text` block. The Anthropic Python SDK call looks like this:

```python
BETAS = ["managed-agents-2026-04-01"]

client.beta.sessions.events.send(
    session.id,
    betas=BETAS,
    events=[{
        "type": "user.message",
        "content": [{
            "type": "text",
            "text": "Build a proposal for Meridian Health. Estimate 600 seats at heavy usage.",
        }],
    }],
)
```

The `session` object is the one returned by `client.beta.sessions.create`. Once the event is sent, Luca can follow progress with `client.beta.sessions.events.stream(session.id, betas=BETAS)`.